At a freight company, Tomasz maintains an agent whose customs lookup sometimes answers at once and sometimes keeps working in the background. He planned to add the tool that lets the model pause only at the moment a lookup turns slow.

In the Claude beta Messages API, that tool is the wait tool, `BetaWaitTool20261101`, and the guidance is to declare it from the first request of a conversation. Declaring it up front means that the `tools` list does not change midway. A hard rule applies as well: a request must declare the wait tool once `messages` holds a `tool_result` whose `status` is `running`, or a later result for the same call. So after Tomasz reports a lookup as running, his requests need the tool, and they still need it when the history contains the later result. He adds it to the opening request.